When processing involves a federally regulated data category, the federal regime usually controls rather than state privacy law, in the view of Anthropic's claude-for-legal privacy-legal plugin, and triage should surface that early instead of as an afterthought. For this reason Claude asks about sectoral federal regimes, termed activity-based federal overlays, ahead of any research into regime-specific assessment triggers, and pauses to research and cite the specific provision if one applies. This ordering begins Step 3, the mandatory assessment check, of the use-case-triage skill.